**Repeated fetches and made-up values after tool results are cleared**

An agent on Claude Sonnet 5.6 might retrieve data it already had, or state an invented value in place of a result that is gone from its context. Invented values can also occur on Claude Sonnet 5.5. The repeat fetching traces to a missing notice: older tool results are removed without the advance warning that Claude 5.5 and earlier models receive. Verify that the agent holds on to needed results whenever it uses context editing with `clear_tool_uses_20250919`.